Two plans that a developer might draft for a Zoom integration do not match how Zoom works: turning event delivery on when a meeting starts, and creating a separate subscription for each meeting. With Zoom webhooks, configuration happens when the app is created, and a single subscription covers all meetings. The Zoom plugin for Claude, in the anthropics/knowledge-work-plugins repository, records both points as pitfalls in its event-subscription guide.